SSO enforcement spreads to a newly verified domain whenever the parent organization requires single sign-on, and it covers the same products. This affects admins who verify a domain so that the Compliance API Activity Feed records account-level activities, such as `user_logged_out`, for members on it. After verification, every person with an email address on that domain, member or not, must sign in with SSO. Anyone the identity provider has not been set up for cannot sign in.